The Zoom Auto Dialer API, as inventoried in the Zoom plugin for Claude, has 14 endpoint operations spread over 8 path templates. The operations are grouped under 3 tags. Call History & Reporting holds 2 operations, Call List Management holds 5, and Prospect Management holds 7, which makes Prospect Management the largest group. These counts appear in the plugin's `references/auto-dialer.md` file.